# Showing Claude the errors in Go code

A platform engineer named Tunde keeps pasting error messages from his editor into Claude Code while he works on a Go service. He would prefer that Claude see those problems itself and move around the code more easily.

His team's Claude Code plugin can include an LSP server, a language server that gives Claude diagnostics and code navigation for one language. The declaration goes in `.lsp.json` at the plugin root:

```json
{
  "gopls": {
    "command": "gopls",
    "args": ["serve"],
    "extensionToLanguage": {
      ".go": "go"
    }
  }
}
```

This example connects the Go language server for `.go` files, with `extensionToLanguage` mapping the `.go` extension to `go`. Tunde can check the file first by running `claude plugin validate .` in his shell from the plugin directory. Afterward, `/reload-plugins` or a new session loads it.